A web developer at a museum spends an afternoon clicking approve on one small edit after another, all for a change she had already agreed in detail. She asks whether she must confirm each one. Anthropic's AI-native SDLC playbook describes Claude Code's auto mode, in which the engineer iterates on and approves the plan, and Claude then applies each change without a per-edit prompt.

The playbook attaches conditions. Auto-accept becomes the default as the guardrails mature: a tuned `CLAUDE.md` (the context file Claude reads at the start of every session), skills that encode policy, hooks that block unsafe actions, and a test suite Claude can run. Even then it is the default for routine work, meaning a tight `spec.md` (the approved requirements and design spec), a small blast radius, and code the tests already cover.